**Delete File on Google Cloud (Anthropic managed)**

On Google Cloud (Anthropic managed), the Claude API's Delete File endpoint (beta API reference) is reached through `claude.googleapis.com`. The project and the workspace ID are both part of the URL, ahead of `/invoke/v1/files/$FILE_ID`:

```bash
curl https://claude.googleapis.com/v1/projects/$ANTHROPIC_GOOGLE_CLOUD_PROJECT/locations/global/workspaces/$ANTHROPIC_GOOGLE_CLOUD_WORKSPACE_ID/invoke/v1/files/$FILE_ID \
    -X DELETE \
    -H 'anthropic-version: 2026-10-21' \
    -H "Authorization: Bearer $(gcloud auth application-default print-access-token)"
```

The bearer token is an access token printed by the gcloud command inside the `Authorization` header.